Nine categories are available for sorting a contract at the start of an IP clause review in anthropics/claude-for-legal. Licensing is split into in-license and out-license. Three categories pair two related forms: consulting or SOW, collaboration or JDA, and acquisition or asset purchase. Employment, vendor MSA and settlement each stand alone, and "other" covers what remains. The classification comes from the Orient step of ip-clause-review, a skill in the ip-legal plugin.